**Q: We've had a few cases where somebody changed a table and nobody knew what fed it or what depended on it. Does the Collibra plugin for Claude help with following data in both directions?**

It covers both directions. Collibra's listing in the Claude marketplace says its MCP server, which connects AI assistants to an enterprise data intelligence platform, lets users "explore upstream and downstream technical lineage." Upstream lineage concerns where data comes from, and downstream lineage concerns where it goes. Four of the listed tools deal with lineage:

```
get_lineage_upstream
get_lineage_downstream
get_lineage_entity
get_lineage_transformation
```

Two of the names match the two directions, while the other two refer to entities and transformations.